**Expanding Across Teams in Claude Enterprise**

Expanding Across Teams is the part of a Claude Enterprise deployment's Scaling Adoption phase that brings Claude to new groups. Priority goes to teams with strong use case fit and willing champions, meaning enthusiastic early adopters. For each new team, administrators conduct a brief needs assessment to identify high-value workflows, provision seats, and deliver tailored onboarding. Developer teams get Claude Code as part of that provisioning. A local champion is also appointed to drive adoption and share early wins across the organization.